MCP Tasks in Claude Managed Agents (beta) are MCP calls that can outlast the usual time limit for an MCP tool, and they have requirements on both sides of the connection. The session must have async tools. The MCP server must support the MCP Tasks extension and protocol version `2026-07-28`. Which calls become MCP Tasks is determined by the MCP server.